**Compaction**

Compaction lets a user continue a conversation with Claude instead of starting a new one. It happens when the context window, the maximum amount of context the model can hold, nears its limit. The app asks Claude to summarize the whole conversation so far, and that summary replaces the context that was there before. Compaction is a summarization technique, so it may drop details.